Before writing any code, a backend engineer at a tutoring service has three doubts: how Zoom identifies a meeting, which login method suits a server with no user present, and how many calls he can make before being throttled.

The `build-zoom-rest-api-app` skill in the Zoom plugin for Claude (from anthropics/knowledge-work-plugins) has three core concept guides, one for each doubt. API Architecture, at `concepts/api-architecture.md`, covers REST design, base URLs, regional routing, the `me` keyword, ID vs UUID and time formats. Authentication Flows, at `concepts/authentication-flows.md`, covers the OAuth flows: S2S (Server-to-Server), User, PKCE and Device Code. Rate Limiting Strategy, at `concepts/rate-limiting-strategy.md`, covers limits by plan, retry patterns and request queuing.

He would read the architecture guide for meeting identifiers, the authentication guide for Server-to-Server OAuth, which the skill associates with backend automation, and the rate limiting guide for throttling.